The Lusha plugin for Claude supports lead generation and the building of prospect lists. It finds people by four attributes: title, seniority, department and location. The companies where those people work can be filtered by industry, headcount, revenue, technographics (the technologies a company uses), funding and intent. Lusha describes this capability in its Claude marketplace listing.